**I'd like Claude to fit some models, plot the results and unpack a few archives. What's already installed in the code execution sandbox?**

All three jobs are covered in the Claude API's code execution tool. Its Python environment ships with these libraries:

- For data science: pandas, numpy, scipy, scikit-learn and statsmodels
- For charts: matplotlib and seaborn
- For math and computing: sympy and mpmath
- As utilities: tqdm, python-dateutil, pytz and joblib

The container also has command-line tools such as unzip, unrar and 7zip for your archives, along with bc, rg (ripgrep), fd and sqlite. A separate group of file processing libraries, including openpyxl and pypdf, is installed too. Because the container has no internet access, Claude can't add packages at runtime.